A nightly job at a customer-support chatbot vendor flags two accounts. One shows as turned down. The other was approved last week and now appears to be waiting again. Both receive zero data retention (ZDR), and the on-call developer needs to know how to respond.

On Claude Platform, the job reads `programs.efs.status`, because ZDR shares its eligibility mark with Enterprise Frontier Safeguards (EFS). The two results need different handling:

| Status | Action |
| --- | --- |
| `rejected` | Stop ZDR, remove the mark, and treat the customer as one without EFS. |
| `pending` after it was `active` | Stop ZDR. |

Stopping ZDR means moving the customer's requests for models under the vendor's ZDR terms to 30-day retention. For the `rejected` account, treatment as a customer without EFS means an unmarked user profile, with requests carrying its ID through the workspace without EFS.